**Q: Can anyone with an API account just start calling `claude-mythos-5-2`?**

No. Claude Mythos 5.2 is available only to organizations verified through Anthropic's verification programs, and the Cyber Verification Program is one example of such a program. For those organizations it is the counterpart to Claude Fable 5.2: it has the same capabilities, and requests to the two models follow the same baseline rules for settings such as thinking and effort.

Even if you already run Claude Mythos 5, confirm that your organization has access to Claude Mythos 5.2 specifically. Do this before you change the model ID from `claude-mythos-5` to `claude-mythos-5-2`.